**Finding the model that a scripted Claude Code run used**

Claude Code can remap a requested model to a newer one, so a script may need to learn which model handled a non-interactive (`-p`) run. With the default text output, v2.1.182 and later send the retirement or remap warning to stderr. A run that uses `--output-format json` or `stream-json` should take the actual model from the result message, where the field to read is `modelUsage`.